A property manager named Devon has a new tenant moving in on Friday. He needs a lease drawn up from his standard form, filled with the tenant's details, sent for signature, and filed once it comes back, and he would rather describe the job than click through menus.

With the SignNow MCP server connected, Claude can take that description in plain language and carry out the SignNow steps. Devon can ask Claude to create a document from his lease template and pre-fill it, then send a signature request to the tenant. A day later he can ask about the invite status, meaning whether the tenant has acted on the request, and when the lease is signed he can have Claude retrieve the signed file. These four kinds of action are the ones SignNow's Claude marketplace listing names, and each starts from Devon saying what he needs.